**A customer ticket quotes "the channel changed while this request ran" with no error code. Which Claude Tag API error is that?**

That text is one of the three messages of `slack_channel_set_up_settings_conflict`, the `409` error for a channel setup request that another change overlapped. The complete set is:

```text
the settings changed while this request ran; read them again and retry
```

```text
the place was removed while this request ran; read it again and retry
```

```text
the channel changed while this request ran
```

In the second message, "place" means a channel or workspace. Ask for `error.details.error_code` from the response to confirm the match. With this code, the returned channel ID isn't reliable, and the setup request can be sent again if it's still needed. The API is in beta for Claude Enterprise organizations only.